A platform engineer named Oskar is scripting a status board for the Claude Code sessions running on his machine. The board can tell that a session has paused, but to learn the reason he opens each paused session by hand.

The JSON output of the agents command holds the answer. Claude Code 2.1.162 (June 3, 2026) added a `waitingFor` field to the output of this command:

```
claude agents --json
```

The `waitingFor` field shows what a waiting session is blocked on, for example a permission prompt. Oskar has his script run the command, read `waitingFor` for the sessions that are waiting, and print it beside each one. A row that reports a permission prompt tells him which session needs his approval before it can continue.